A vineyard has a PHP web shop and a Java cellar app, both offering Claude a function that totals cases of wine. The developer wants the function to carry an identical name in each, so their logs line up.

With the tool runner, the beta SDK helper that runs tools for Claude, the two languages arrive at a name differently. In PHP the name is typed out in the `definition` array of a `BetaRunnableTool`:

```php
definition: [
    'name' => 'calculate_sum',
    // description and input_schema follow
],
```

The Java SDK derives it from the input class by converting the class name to snake case:

```java
static class CalculateSum {
    public double a;
    public double b;
}
```

`CalculateSum` yields `calculate_sum`. To match the PHP string, the developer chooses a Java class name whose snake-cased form is that string.